**Running Claude Opus 5 without thinking**

An application that wants Claude Opus 5 to answer with thinking turned off is limited to three settings: `low`, `medium`, or `high`. Sending `thinking: {"type": "disabled"}` together with `xhigh` or `max` gets a 400 error. Code carried over from Claude Opus 4.8 should be checked for that pairing, since the rule is a breaking change. Capability-critical work that calls for `max` therefore has to leave thinking on. These five values are the levels of effort, the main steering control of Claude Opus 5 when it launched on July 24, 2026.